**Choosing when one Polygon wallet starts syncing in TRES Finance**

To give a single Polygon wallet its own sync start date, the wallet address first has to become an internal account `id`, which `internalAccount(identifier: "0x...")` returns. With that `id`, `platformSettings(platform: POLYGON, internalAccountId: {id})` reveals the present `minLastSyncedAt`. Claude is directed to display the old and new dates and to get the user's approval before writing anything. The write, shown here with a sample date, is:

```graphql
setPlatformSettings(platform: POLYGON, internalAccountId: {id}, minLastSyncedAt: "2025-01-01T00:00:00+00:00")
```

These steps come from the tres-settings-management skill in the TRES Finance plugin for Claude Code.